**`/hooks` and `/plugin` after an unchecked call**

`/hooks` helps you look for a hook in Claude Code, and `/plugin`, in a terminal session, shows the active mods.

```text
/hooks
/plugin
```

Use them when Claude says auto mode couldn't check a call after a hook or mod changed input. Turn off the hook or mod that changed the call or an earlier call in the same Claude response, or ask your administrator to turn it off. Alternatively, switch to Manual mode and approve the call yourself. Either way, ask Claude to try the call again.